Before the attorneys at a three-person law office add any outside tool to Claude, the office manager wants to know one thing: has anyone confirmed who made it? One attorney has asked for a patent research plugin, and the manager looks it up.

The marketplace page for the Patsnap IP Plugin answers this in its developer tier field, which reads "Verified." Verified plugins come from developers whose identity Anthropic has verified, and the developer named on the page is Patsnap. The label, as defined there, is a statement about the developer's identity.

The same page files the plugin under three categories: Legal, Law and Reference docs. The manager notes the maker, the tier and the categories in her reply to the attorney.